**The `evaluation` field on Managed Agents tool use events**

`evaluation` is an optional field on tool use events in Claude Managed Agents (beta). It shows which resolved `permission_policy` produced `evaluated_permission`, the server's decision for the call. Its `type` is one of:

- `always_allow`, which accompanies `allow`.
- `always_ask`, which accompanies `ask`.
- `auto`, where the server judged this invocation individually.

On `agent.custom_tool_use`, the field is absent when `evaluated_permission` is absent. It is also absent when the server refused the call before any policy applied, for example because the tool was removed from the session; such a refusal has `evaluated_permission` `deny`.